Pull requests now arrive faster than a principal engineer at a logistics firm can read them, and nobody reports to him, so he can't simply assign a fix. He wants to know how to lead in that position. His questions match the agenda of "Back to Individual Contributor (IC)", a webinar in the Guest Lecture Series on Engineering Leadership that Anthropic's claude.com site lists for December 17, 2026. An individual contributor (IC) is an engineer who doesn't manage a team. According to the listing, the session covers what good engineering leadership looks like "when code is cheap", in three parts: what to measure, how to review, and how to influence without a team under you. Grab's Ryan Law is the speaker, giving his own views rather than Anthropic's.